A manufacturer's developer builds a maintenance-planning agent on Claude Managed Agents. The workspace uses the company's own storage and reviewers, and it meets the conditions for running sessions. While writing onboarding notes, he states that the agent's conversations fall under that same arrangement.

The arrangement is Enterprise Frontier Safeguards (EFS), the Claude Platform program that lets an organization bring its own storage and do its own review. His note is wrong for agent sessions. Anthropic stores the data of every Claude Managed Agents session, and that data includes the session's prompts and responses. EFS doesn't cover it.

Being able to run sessions in an EFS workspace and having their data covered by EFS are separate matters. He rewrites the note to say that what technicians send the maintenance agent, and what it answers, is session data stored by Anthropic and outside EFS coverage.